**Goal of AI Fluency, per Claude Academy? Just faster output?**

Efficiency is one of four aims. In the Claude Academy course "AI Fluency: Framework & Foundations", AI Fluency is meant to help you interact with AI systems in ways that are effective, efficient, ethical and safe. Reducing it to speed drops the other three. The course names the means as well: you get there by developing practical skills, knowledge, insights and values. These four qualities of good interaction are presented in the lesson "Why do we need AI Fluency?", which looks at what being "fluent" with AI means.